Marta leads an engineering department and keeps a wiki page telling developers which models to pick and how hard to run them. Few people read it. The Enterprise Admin Console can enforce those choices through the **Model list**, on the **Connection** page under **Organization settings > Desktop 3P**. In Claude Code in the terminal, the `/model` command lists the organization's models, and developers can pick only the models on that list. Each entry has two further fields that Claude Code follows. **Tier alias** makes Claude Code use that model for a tier, so a developer who starts it with `--model haiku` gets the model that Marta assigned to that tier. **Max effort** sets a ceiling, and developers can't raise that model's effort above the level she sets.